Fatima, an identity administrator, has been asked to prepare her company's app registration so that Claude in Office can send scoped access tokens to an internal endpoint. She wants the steps, and she wants tokens that the endpoint's validator will accept.

To support the Claude Office add-in's `entra_scope` manifest key, she works on the app registration in Entra. She uses **Expose an API** with the Application ID URI `api://<guid>`, adds a scope such as `access_as_user`, grants the same app delegated permission to that scope, and then grants admin consent for the tenant.

In the app manifest she sets:

```
accessTokenAcceptedVersion: 2
```

With that value the issued token uses v2.0 claims: `iss = login.microsoftonline.com/<tid>/v2.0`, `azp` and `preferred_username`. If it is left unset, the tokens are v1.0, which her validator may reject.